A team building a recipe-planning app finds a prompting technique in Anthropic's prompting best practices that mentions one particular Claude model. Their app runs on a different model, and an engineer proposes pasting the technique into the production prompt anyway.

The rule on Claude Platform depends on whether a technique names a model. General techniques apply to current Claude models, including Claude 4.6 and later models and Claude Haiku 4.5, except where a model is named. A technique that names a model should be treated as measured on that model.

The team's next step is therefore a test. They run the changed prompt against their own evaluations, meaning their own test cases for meal plans, on the model they actually use, and decide from those results. Techniques that name no model, such as giving clear and direct instructions, already cover their model if it is a current one.